**Q: My app has to manage sessions inside Zoom Events from start to finish: list, view, create, edit and remove them. What scopes cover that?**

Each of those five operations has its own granular OAuth scope. The partner-built Zoom plugin in Anthropic's knowledge-work-plugins repository lists them in its scopes reference:

- Listing sessions uses `zoom_events:read:list_sessions`.
- Getting the session information uses `zoom_events:read:session`.
- Creating a session uses `zoom_events:write:session`.
- Updating a session uses `zoom_events:update:session`.
- Deleting a session uses `zoom_events:delete:session`.

Listing sessions and getting one session are separate read scopes, and creating (`write`) is separate from editing (`update`). All five also exist with an `:admin` suffix, such as `zoom_events:delete:session:admin`.